Claude Code 2.1.358 was the version bundled in three consecutive Claude Desktop builds of late December 2026: v20.3155.0 and v20.3155.1, both dated 2026-12-24, and the follow-up update v20.3155.2, dated 2026-12-28. Someone who wants to know what changed in any of the three reads a single set of release notes, the ones listed under v20.3155.1.